Writing one large prompt in a single pass is not the suggested method for a Claude support chatbot that greets customers, explains products and generates quotes. Take one task at a time, work out what Claude needs in the prompt to perform it well, and write that portion before moving on. The payoff arrives during debugging, when a single piece can be revised fast. Anthropic's car insurance example builds its prompt in such subsections, beginning with the task called "Greeting and general guidance".